**I'm new to this topic. Am I right that Mercari moved from agents tied to one person toward agents a whole team shares?**

Yes, that is the claim made in the description of Yu Nakai's Code w/ Claude 2026 session, "Toward human-on-the-loop: How Mercari is transforming our software development into AI-native." It says the Agent-Spec Driven Development (ASDD) and Agent Harness that Mercari built turned "individual-bound agents into team-shared ones across the SDLC." SDLC stands for software development life cycle, so the sharing is described as spanning the development process. The same description names the problem Mercari faced beforehand: 100% of employees used AI, but expertise had become trapped in individual chat logs.